**Receiving a thread's events as a stream on Amazon Bedrock**

A client that wants a session thread's events streamed, instead of listed through the `/events` path, uses the `/stream` path in the beta Managed Agents API for Amazon Bedrock. The request is a `GET` that names the session and the thread:

```
GET /anthropic/v1/sessions/{session_id}/threads/{thread_id}/stream
```

Built-in tool call results may show up as `agent.tool_result` or as `user.tool_result`, so neither event type can be ignored. This endpoint is Stream Session Thread Events.